Two sessions of the same Claude Managed Agents (beta) agent can follow different permission policies. For example, one session starts in the morning while the agent toolset is on `always_allow`. At noon you update the agent to `always_ask`, and a second session starts afterward. The second session waits for approval on each call, while the first, still running, retains its original toolset configuration. Bringing the morning session in line requires a separate step: updating that session's tools.